"Can I just copy my override files across?" asks a developer whose language-tutoring service runs self-hosted Claude Managed Agents 0.15.0 on Docker Compose with several mounts of his own. Copied unchanged, they leave the server unable to find his files.

When upgrading from 0.15.0 or earlier, the new release keeps its Compose files one level down, in `compose`, and uses different paths inside containers. He edits the new release's `.env`, `compose.config.yaml`, and Compose files as follows:

* Relative paths in his own Compose files go up one level, so `./bin` becomes `../bin`.
* The server's service in his own Compose files changes from `cma-onprem` to `cma-server`.
* Container paths under `/etc/cma-onprem/` move to `/etc/cma-server/`.
* Container paths under `/run/cma-onprem/` move to `/run/cma-server/`.

In `volumes:` lines, the container path follows the first colon; renaming the host path before it makes Docker mount an empty directory.